**Two unrelated services broke on November 30. Common cause?**

*One runs Claude Sonnet 4.5, the other Claude Opus 4.8 with `speed: "fast"`. Both started getting Claude API errors the same day.*

They were two separate changes, both dated November 30, 2026.

First, Claude Sonnet 4.5 was retired on the Claude API. All requests to `claude-sonnet-4-5-20250929` or `claude-sonnet-4-5` began returning an error, and Claude Sonnet 5.5 was the recommended upgrade. That date was for the Claude API; Model deprecations lists the dates for other platforms.

Second, fast mode was removed for Claude Opus 4.8, so requests to `claude-opus-4-8` with `speed: "fast"` began failing. The model itself stayed available. Remove `speed` to remain on it, or migrate to Claude Opus 5.5 and keep `speed: "fast"`.